A reply from Claude's Messages API holds its content as blocks, so showing an answer to a user means picking out the text. Python's `next`, given a generator filtered by `hasattr(block, "text")` and a default of None, returns the first such text, or None if the reply contains none. The Claude Cookbook's recipe on Pydantic and Anthropic tool use, dated April 12, 2024, applies this to the `response` object from `client.messages.create` and names the result `final_response`.

```python
final_response = next((block.text for block in response.content if hasattr(block, "text")), None)
```